Bun's Rust port, migrated from Zig with Claude Code, showed memory improvements that Anthropic reported in July 2026. According to Anthropic, every memory leak that the team's tooling can detect had been fixed, a claim limited to detectable leaks. One benchmark, consisting of 2,000 repeated builds, dropped from 6,745 MB of memory to 609 MB.